Claude Haiku 5.5 is a valid advisor and Claude Sonnet 4.6 is not when the request's top-level `model` is `claude-opus-4-6`. That field names the executor in the Claude API's advisor tool (beta), the model that asks an advisor for a plan mid-generation. Besides Haiku 5.5, the Claude Opus 4.6 executor takes Sonnet 5, 5.5 and 5.6, six Opus versions (4.6, 4.7, 4.8, 5, 5.5, 5.6), and Fable and Mythos at 5, 5.1 and 5.2, for a total of 16.